**TestDino Plugins**

TestDino Plugins is the collection of official plugins and integrations for TestDino, whose product runs at app.testdino.com. It links Playwright, CI/CD and AI coding agents to a team's test data through the TestDino MCP server, so users can inspect runs, debug flaky tests and manage manual testing in natural language. Its README carries an MIT license badge and sits at testdino/README.md in the GitHub repository anthropics/claude-plugins-community. That repository is marked deprecated and will be archived and then deleted; it points users to claude.ai/plugins for finding plugins.